**Can I tell which Amazon Bedrock integration a repo uses just from its Anthropic SDK dependency?**

Usually not. Both `bedrock-mantle` (the Messages API on Bedrock) and `bedrock-runtime` (InvokeModel and Converse) share these packages: `anthropic[bedrock]` in Python, `@anthropic-ai/bedrock-sdk` in TypeScript, `Anthropic.Bedrock` in C#, `com.anthropic:anthropic-java-bedrock` in Java, and `anthropic --features bedrock` in Rust.

Go is the language where the name gives it away. The path `github.com/anthropics/anthropic-sdk-go/v2/bedrock` goes with `bedrock-mantle`, while `github.com/anthropics/anthropic-sdk-go/bedrock`, without `v2`, goes with `bedrock-runtime`.

A repo might also have no Anthropic package at all, since `bedrock-runtime` can be called with the AWS SDK. Before migrating to Claude Platform on AWS, check the base URL or client class to be sure.